The value of `store.migrate_grant_to` (`CMA_STORE__MIGRATE_GRANT_TO`) is a database role name: the role that your self-hosted Claude Managed Agents servers use, in a setup where another role runs the `migrate` command. Every migration then grants that role the privileges it needs. The setting has no default and applies only with `store.backend: postgres`. Kubernetes deployments use the Helm chart's `migrate.grantTo` value instead. Here the servers' role is named `cma_app`:

```yaml
store:
  migrate_grant_to: cma_app
```